# Checklist for administrators of the Code tab: Claude Desktop 20.10192

Use this list when approving v20.10192.0 or its update v20.10192.1, both dated 2026-12-29 and covered by the notes of 20.10192.0. The feature items apply to third-party (3P) deployments.

- [ ] **Versions.** Both builds bundled Claude Code 2.1.358. The SSH helper version was b1ed95ffed62b0c8bc4407649cafdd5df48a5df8, and the SSH host launcher contracts were 1 for sessions and 2 for plugin commands.
- [ ] **"Always allow" over SSH.** For tools of connectors in `managedMcpServers`, this approval could last into later Code sessions on that host. Setting `mcpPersistentAlwaysAllowEnabled` to `false` prevented it.
- [ ] **Auto-continue.** A Code session halted by the token limit resumed on its own at the reset, if the reset fell within 24 hours. With `autoContinueAtUsageLimit` set to `false` in Claude Code's managed settings, it stayed off until a user turned it on.
- [ ] **Live artifacts.** These web pages saved by Claude arrived in Code sessions on the user's computer, including where tasks were turned off. Claude could find, change, and make them. `liveArtifactsEnabled` set to `false` switched them off.
- [ ] **Fast mode.** It cost more and produced faster output at equal model quality. To offer it, `supportsFastMode` had to be set on models in `inferenceModels` whose provider had it: the Claude API, a gateway, or Vertex AI for some models and regions.
- [ ] **Browser sign-ins.** In Code sessions on the user's computer, the built-in browser kept website sign-ins after Claude quit and shared them with tasks. Keep cookies set to Until quit stopped this, and it was still the default in HIPAA-ready organizations.